After a network change at a regional airline's office, Lena's queue fills with two similar complaints about Claude Desktop. Some staff see "Can’t reach api.anthropic.com", and others see "Couldn’t load your organization’s configuration".

The company manages Claude Desktop 3P through the Enterprise Admin Console, where Anthropic hosts the settings, and devices need `api.anthropic.com` at every launch and while the app runs. The two messages call for different checks.

"Can’t reach api.anthropic.com" means Lena has to restore access to that host. The app retries in the background, and a user who quits and reopens it triggers an immediate retry.

"Couldn’t load your organization’s configuration" sends her looking for a proxy or web filter that answers in place of `api.anthropic.com`, for example by returning a 403 block page.